**Post-incident review: a misspelled `ANTHROPIC_PROFILE` stopped a deployment**

*Scenario.* In this illustrative case, a worker that calls the Claude API through the Anthropic SDK failed to authenticate after a release. Its environment held a full set of Workload Identity Federation (WIF) variables, plus one new line:

```bash
export ANTHROPIC_PROFILE=stagng-profile   # intended: staging-profile
```

*Cause.* A profile is a named configuration file, and `ANTHROPIC_PROFILE` makes the SDK load `<config_dir>/configs/<name>.json`. No `stagng-profile.json` existed. The team expected the SDK to move on to the federation variables, but a named profile that is missing produces an error, and the next credential source is not tried.

*Why the profile was consulted first.* The SDK takes the first source that yields a credential. It begins with a constructor argument (API key, access token or credentials), then `ANTHROPIC_API_KEY` or `ANTHROPIC_AUTH_TOKEN`, then `ANTHROPIC_PROFILE`. The federation environment variables are fourth. Last is the active profile from `<config_dir>/active_config`, with a profile named `default` as the fallback. The worker had neither a constructor argument nor a key, so resolution reached the third step and ended there.

*A second surprise after the fix.* With the name corrected, tokens were scoped to the workspace written in the profile, although `ANTHROPIC_WORKSPACE_ID` named another. This is the defined behavior. Once a profile is loaded, environment variables supply only the fields that it leaves out, and an explicit `workspace_id` in the file stays in force.

*Actions.*
- Check that the named profile file exists in the image before release.
- Omit `workspace_id` from the profile where each deployment should set its workspace through `ANTHROPIC_WORKSPACE_ID`.